Only a cryptographic fingerprint of the file is sent; the file itself is not uploaded, not watermarked and not changed, and what it contains stays private to its owner. That is how spArxx.io describes the way it handles creative work submitted for a blockchain timestamp through its Claude marketplace connector, and it is what the company means when it calls the process zero-knowledge by design.